**Models with preserved thinking and compacted history**

Models with preserved thinking run a prefix check on thinking blocks sent back to the Claude API. This matters for threshold compaction, the beta feature that replaces older context with a summary in a `compaction` block. A thinking block in a turn kept after that summary was produced while the full history was present. Once the summary has taken the history's place, the block fails the prefix check, and a failed check can cause a 400 error. Removing `thinking` and `redacted_thinking` blocks from the kept assistant turn avoids the mismatch.